Before going on leave, a developer at an event staging company writes a handover note. Her application to Anthropic, made through the vendor of a Claude-based crew-briefing tool, may be decided while she's away, and her stand-in asks when to escalate to a person.

The note points to the application's page in the Verification Portal, Anthropic's site for applying to programs. For Enterprise Frontier Safeguards (EFS), which is in beta, **Contact support** is the next click in three cases. One is **You're approved** with **Set up organizations**, where the EFS terms aren't open to the company. Another is **Setup isn't open for this organization yet**, where the company is approved but this organization can't accept the terms. The last is **Not eligible yet** with no word on when to apply again. If that page does give a time, the stand-in waits until then and clicks **Apply again**.